A search run across a whole repository can return matches from a virtualenv, the `.git` directory, build output or a copied-in library. When taking inventory for an upgrade of the `anthropic` Python SDK from 0.x to 1.x, all four locations are left out of the search, which is run with `rg -n -F` for literal strings. The limit on editing is firm as well: changes never go into installed packages or vendored third-party code, even if a string like `import httpx` turns up there.